**Nine advisors from the Opus, Fable and Mythos families**

Some Claude API executors take advice, through the beta advisor tool, from a set of nine models: `claude-opus-5`, `claude-opus-5-5`, `claude-opus-5-6`, `claude-fable-5`, `claude-fable-5-1`, `claude-fable-5-2`, `claude-mythos-5`, `claude-mythos-5-1` and `claude-mythos-5-2`. The executor is the request's top-level `model`, and it consults whichever advisor the tool's `model` field names. These nine serve the executors `claude-mythos-5`, `claude-fable-5`, `claude-opus-5`, `claude-opus-5-5`, `claude-opus-5-6` and `claude-sonnet-5-6`. Within that group, a Sonnet advisor is valid in a single case: when both the executor and the advisor are `claude-sonnet-5-6`.